**Q: I switched to Claude Opus 5.6 and now get a 400 saying "bound to a different conversation". What does that mean?**

Your request changed something earlier in the history. On Claude Opus 5.6, Messages API conversations need to be append-only: you add new content at the end and leave what came before alone. Whenever you send back a thinking block (a content block of type `thinking` from an earlier response), the API runs a prefix check. It confirms that the `system` prompt, the `tools`, and the messages preceding that block are unchanged. By default, a request that fails gets the "bound to a different conversation" 400 error. Look for code that rewrites the system prompt, alters tool definitions, or modifies old messages between turns.